A fitness planning app peeks at the first reasoning fragment that Claude sends. If it is blank, the app assumes the whole block is blank and stops listening, so users sometimes miss reasoning text that came a moment later.

Empty `thinking_delta` events are normal in a streamed Claude Messages API response, and they occur in two cases. When the thinking display setting is `"omitted"` or `"updates"` (beta), a thinking block that holds reasoning still streams at least one `thinking_delta` whose `thinking` string is empty, followed by its signature. Separately, a block that does have text can begin with empty deltas.

A blank first delta therefore says nothing about the rest of the block. The app should keep appending `delta.thinking` until `content_block_stop`, accept the `signature_delta` that comes just before it, and show the panel once non-empty text has appeared.